An event-ticketing chatbot runs on Claude Platform on AWS. A web service handles the first message, and a background job running under a separate IAM role handles the follow-ups. Those follow-ups fail right away with a 404 carrying `error.details.error_code: "thread_not_found"`.

The chatbot relies on message threads, a beta Messages API feature (header `message-threads-2026-08-12` on every request) that holds a conversation on the server for a short time. A continue request can fail this way when it comes from a different organization, workspace, user or service account than the one that created the thread. The error itself doesn't say so.

Use the same API key and workspace throughout a thread, and on Claude Platform on AWS the same IAM role or user. Here, that means the web service and the background job send their thread requests under one role.